Detailed table documentation for a generated company data analysis skill is kept in separate reference files. Entity definitions and relationships go in `references/entities.md`, KPI calculations and formulas go in `references/metrics.md`, and every domain has a file of its own, such as `references/[domain1].md`. The table pointing to these files is called Knowledge Base Navigation, and it is part of the template of the data-context-extractor skill in the data plugin of Anthropic's anthropics/knowledge-work-plugins repository.